**Q: How do a web tool's `allowed_domains` and the environment's `allowed_hosts` relate in Claude Managed Agents? I assumed they were independent lists.**

With `limited` networking, they haven't been independent since October 7, 2026. Each `allowed_domains` entry on an enabled web tool (`web_search` or `web_fetch`) must be within the environment's `allowed_hosts`. If one isn't, creating the session fails with a 400 error, and so does a session update that adds such an entry.

Matching is strict. An `allowed_hosts` entry matches one exact host unless it starts with `*.`. This list therefore doesn't include `docs.example.com`:

```json
["example.com"]
```

There are two ways to clear the error: add the missing host to `allowed_hosts`, or delete the entry from `allowed_domains`.